Priya runs operations at a design studio that has just hired a dozen contractors, and she has spent the morning typing their email addresses into invitations one at a time. The studio uses Claude on a Team plan, which gives her a faster route: the invite link. On Claude Team and Enterprise plans, an admin can share a single link that lets teammates join the organization directly, with no individual email invitation for each person.

Control of the link belongs to Admins and roles above them. They can generate it, copy it, disable it, and regenerate it. Since Priya is an Admin, she can copy the link from Organization settings > Members and post it once for all twelve. Organizations that use SSO (single sign-on) don't have invite links at all.